Halfway through a long job, the developer of a hiking-trail guidebook generator notices the cost climbing and tries to attach a spending ceiling to the running session. The update fails.

In Managed Agents (beta), a session budget, the platform-enforced dollar cap, can be attached only at creation. Adding one to a session created without it returns a 400 error, and so does re-adding one after removal. The next session should carry the cap from the start, as in this Python call with a $3 limit:

```python
session = client.beta.sessions.create(
    agent=agent.id,
    environment_id=environment.id,
    budget={
        "type": "limit",
        "max_list_cost": {"amount": "300", "currency": "USD"},
    },
)
```

To keep that session capped, the developer changes the budget and never removes it. Deployments, which start sessions and copy their cap onto each, are looser: `"budget": null` clears a deployment's budget, and it can be set again afterward.